**Q: Longtime Vim user on Ghostty here. Do I need to edit my terminal config for Shift+Enter in Claude Code, and which motions do I get?**

No config edit is needed. Claude Code 2.1.0 made Shift+Enter work out of the box in iTerm2, WezTerm, Ghostty and Kitty without modifying terminal configs. The same release added new Vim motions: `;` and `,` repeat f/F/t/T motions, the `y` operator yanks along with `yy` and `Y`, and `p` and `P` paste. It also added `>>` and `<<` for indent and dedent, and `J` to join lines. The new text objects were `iw`, `aw`, `iW`, `aW`, `i"`, `a"`, `i'`, `a'`, `i(`, `a(`, `i[`, `a[`, `i{` and `a{`.